**Q: I'm new to the Anthropic Rust SDK. Where are an organization's service accounts, and what comes back when I call those methods?**

Start from `client.organization().service_accounts()`. A single service account comes back as the `ServiceAccount` type, which is what awaiting four of the five methods returns:

- `create(ServiceAccountCreateParams)` sends `POST /v1/organizations/service_accounts`.
- `retrieve(ServiceAccountRetrieveParams)` sends `GET /v1/organizations/service_accounts/{service_account_id}`.
- `update(ServiceAccountUpdateParams)` sends `POST /v1/organizations/service_accounts/{service_account_id}`.
- `archive(ServiceAccountArchiveParams)` sends `POST /v1/organizations/service_accounts/{service_account_id}/archive`.

The fifth method is `list(ServiceAccountListParams)`. It sends `GET /v1/organizations/service_accounts`, and awaiting it returns `Page<ServiceAccount>` instead of one account.